**We're two parents traveling with kids. Can the Civitatis plugin tell us whether a tour has spots on a particular day, or does it only show general descriptions?**

It can check a particular day. The Civitatis plugin in the Claude marketplace checks live availability for an activity by date and by time slot, and the check includes options for adults and for children. For a family like yours, that means you can name the date you have in mind, see which time slots are available for the tour, and look at both the adult and the child options. Among the plugin's tools, two carry availability in their names: `check-availability` and `check-availability-batch`.